For an archive of raw Claude API replies, a poetry-workshop site fetches each HTTP body whole and then slices it with its own chunking function before writing to disk. The Anthropic Python SDK can hand over the body in pieces directly. Open the call with `.with_streaming_response`, which lets your code stream the response body and must be used as a context manager, then pick one of three iterators: `.iter_bytes()`, `.iter_text()`, or `.iter_lines()`.

```python
from anthropic import Anthropic

client = Anthropic()

with client.messages.with_streaming_response.create(
    max_tokens=1024,
    messages=[{"role": "user", "content": "Suggest a haiku prompt."}],
    model="claude-opus-5-6",
) as response:
    for line in response.iter_lines():
        print(line)
```

With the async client, open the block with `async with` and loop using `async for line in response.iter_lines():`. The same `async for` rule covers the other two `iter_` methods. These iterators deliver the HTTP body; streaming Claude's output as events is a separate feature.